The official Model Context Protocol (MCP) SDKs do not follow one common timetable for new protocol revisions, meaning new versions of the protocol. Every SDK adopts a revision on its own schedule. For that reason, a developer should check the documentation of the particular SDK, such as the Go or Java one, to learn which revisions it supports before building an MCP server or client that relies on a given revision.